The authentication guide in the REST API skill of the partner-built Zoom plugin, which lives in Anthropic's knowledge-work-plugins GitHub repository, covers webhook security alongside its OAuth material. A webhook is an HTTP request that Zoom sends to an application's endpoint to report an event. The guide tells developers to verify the signature on each such request, and its example handler performs that check before it touches the event:

```javascript
app.post('/webhooks/zoom', (req, res) => {
  if (!verifyWebhook(req, process.env.ZOOM_WEBHOOK_SECRET)) {
    return res.status(401).send('Invalid signature');
  }
  
  // Process webhook
  const event = req.body;
  // ...
});
```